`uom` and `as_of` are columns in the claude-for-manufacturing plugin's consolidated dataset, and the contract limits what a consuming skill may do when either falls short. `uom` holds the unit of measure. If a row lacks it, the skill reports the quantity, refuses to aggregate it and says why. `as_of` is a timestamp with zone recording when the originating system logged the row. If it cannot be resolved to a time zone, the row can still be counted but cannot be used for correlating.